**Q: My port finally compiles cleanly. Does the Claude Code Migration Kit have anything between that and the full test suite?**

It has Step 5, called Run it, which sits between Step 4 (Compile) and Step 6 (Match behavior). First you run hello world. After that you run the smallest end-to-end command that your binary supports. The kit's principle for this ordering is "Cheap proofs before expensive ones." The expensive proof comes in Step 6, where the new code's behavior is matched against the old code using either the inherited test suite or a parity harness. Step 5 has no dedicated prompt or script listed as its kit artifact.